**Recovering from an interrupted scheduled update of offline Claude Desktop on Linux**

If a scheduled update of the offline Linux package of Claude Desktop on third-party (3P) is cut short, the next run of the scheduled update commands completes it. The exception is when the new version has been removed from your apt repository. The device then has to go back to the version it ran before the update, so don't remove that older version until the whole fleet has moved on. The command that restores it, run on the device, is:

```bash
sudo apt-get install --reinstall claude-desktop
```